**We need our own arrangement of video tiles and controls. How far can the Zoom Video SDK UI Toolkit be broken into individual pieces?**

Not far enough for a fully custom layout. The Zoom plugin for Claude, a partner-built plugin in the anthropics/knowledge-work-plugins repository, addresses this on its UI Toolkit troubleshooting page under the heading "I Need Granular UI Components". It describes the UI Toolkit as optimized for fast, prebuilt UI, and says the toolkit is not meant to expose every internal tile or control as a first-class primitive, that is, as a separate building block you can use on its own.

For developers who need a fully custom layout, the page's recommendation is to use the raw Zoom Video SDK and build the UI themselves.